`experimental-claude-tag-2026-10-21` is the beta header that goes with the Claude Tag API endpoints added on December 3, 2026. Those endpoints operate on an Access bundle and cover two of its contents, the GitHub repositories and the plugins. For each of the two, a caller can read what the bundle holds and can replace it. At release, the endpoints were in beta for Claude Enterprise organizations.

```text
experimental-claude-tag-2026-10-21
```